**Two services build the `search_result` blocks for my Claude request. One adds a `citations` field, the other omits it. Will that matter, given citing is presumably on by default?**

It matters, and the default is the opposite of what you expect. Citations on `search_result` blocks, which carry your own content for Claude to cite, are disabled unless you turn them on. The switch is the optional `citations` object, with an `enabled` boolean:

```json
"citations": {"enabled": true}
```

All search results in a single Claude API request must use the same citations setting. If one service sends `true` and the other leaves the field out, the request mixes enabled blocks with blocks on the disabled default. Have both services set the same value.